**This seems contradictory to me. If Claude caches my prompt, surely a copy of the text gets saved somewhere. How can prompt caching count as zero data retention?**

Under zero data retention (ZDR), prompt caching on Claude Platform does not store your prompts or Claude's outputs. What the cache holds is KV (key-value) cache representations and cryptographic hashes of the cached content, and those are kept in memory only, not stored at rest.

They are held for the cache TTL, the entry's minimum lifetime, which is 5 minutes for the standard cache or 1 hour for the extended one. After expiry they are deleted promptly, though not immediately.

Prompt caching's ZDR eligibility applies to the `/v1/messages` endpoint, and restrictions apply to Covered Models.